While testing a small TypeScript agent under his own account, Anders sees tools from services he connected on the Claude website. He tried passing an empty server list, and they are still there.

These are claude.ai MCP connectors. The Claude Agent SDK loads them when the session authenticates with a claude.ai login, regardless of `settingSources`, the option that selects user, project, and local settings. Passing `mcpServers: {}` does not suppress them. They are not loaded when `CLAUDE_CODE_OAUTH_TOKEN` holds a token from `claude setup-token`.

Anders can disable the connectors in any of three ways:

- Set `strictMcpConfig: true`.
- Set `disableClaudeAiConnectors: true` in settings.
- Set `ENABLE_CLAUDEAI_MCP_SERVERS=false` in `env`.

The login condition also explains why a teammate who runs the same code with a `claude setup-token` token never sees the extra tools.